A group in the Admin Console for Claude Desktop on 3P may set its own status line program and still find that some devices run the organization's. Suppose the organization defined a `win32` program and the group set just the top-level `command`: the group's Windows devices continue with the organization's program. The cause is that `platformOverrides` in `sessionStatusLine` is retained from the organization, and the fix is to give the group a `command` for that system as well.